**Q: Writing a thin wrapper that targets several Claude backends. For which ones should it forward `inference_geo`?**

Forward it to three: the first-party Claude API, Claude Platform on AWS, and Claude Models on Google Cloud (Anthropic managed). Those platforms accept `inference_geo`, the parameter that selects where model inference runs, on Claude 4.6 and later models.

Leave it out for the OpenAI SDK compatibility endpoint, where the parameter is not available. It is also not applicable on Amazon Bedrock, Claude Models on Google Cloud (Google managed), or Claude in Microsoft Foundry.

Watch the near-duplicate names in your routing table. Claude Platform on AWS takes the parameter while Amazon Bedrock does not, and on Google Cloud only the Anthropic managed offering does.